**Announcement, digest or correction: comparing three skills in Telegram Posts Skills - Automations.app**

Three Agent Skills in the Claude marketplace plugin Telegram Posts Skills - Automations.app produce posts that report information. They differ in the occasion that they serve and in the qualities that the plugin's listing names for each.

| Skill | What it does | Post types | Stated standards |
|---|---|---|---|
| `telegram-channel-announcement` | Drafts or improves | Channel announcement, product update, event reminder, service launch, breaking operational notice | Dated, verified facts |
| `telegram-editorial-link-digest` | Creates | Channel digest, weekly roundup, resource bundle, news post | Accurate summaries, dates, clear sources, verified links |
| `telegram-correction-status-update` | Prepares | Correction, delay, cancellation, incident update, clarification | Accurate chronology, uncertainty, clear action, evidence |

Time appears in all three descriptions. Announcements rest on dated facts, digests carry dates, and corrections keep an accurate chronology, that is, the order in which things happened.

Verification takes a different form in each. For the announcement skill, the facts are what is verified. For the digest skill, the links are verified and the sources are made clear. The correction skill's description names evidence, and it is the only one of the three that lists uncertainty and a clear action.

The destinations differ too. The announcement and digest skills are described in terms of a Telegram channel, while `telegram-correction-status-update` prepares posts for either a channel or a group.

An event shows the boundary between two of them. A reminder that the event is coming belongs to `telegram-channel-announcement`, whereas a post saying that it is delayed or cancelled belongs to `telegram-correction-status-update`.